**Q: What are the link and reference rules for the Word report in Anthropic's earnings-analysis skill? Some of my consensus data comes from a subscription service with nothing to link to.**

List that consensus source anyway. The skill's best-practices guide (earnings-reviewer plugin, GitHub repository anthropics/financial-services) has an earnings update end with a "Sources & References" section listing all earnings materials with dates, prior period references, and consensus data sources, even when subscription data has no link. The guide marks hyperlinks as critical. All URLs in the Word document must be clickable, blue, underlined hyperlinks with meaningful display text, tested so that Ctrl+Click opens the correct page. No raw URLs may appear anywhere, and SEC filings link to the EDGAR viewer.